Gabriel administers the servers that his team uses with MCP, the Model Context Protocol. A teammate asked him to handle the tunnels for those servers from the command line, and the copy of Anthropic's command-line tool on his jump host, installed in the first days of July 2026, has no support for them.

The feature is MCP Tunnels, and the tool is the `ant` CLI. Version 1.18.0, released on 2026-07-16, added API support for MCP Tunnels. The earlier July builds came before that support: 1.15.0 (2026-07-01), 1.16.0 (2026-07-02) and 1.17.0 (2026-07-10). Gabriel should update the jump host to `ant` CLI 1.18.0 or later, and record 1.18.0 as the minimum version in any runbook that works with MCP Tunnels through `ant`.